**Does the MCP tunnel's TLS guarantee delivery, or only confidentiality?**

Claude Enterprise. I'm listing what we can and can't count on from it.

**Answer:** Delivery isn't guaranteed. A system between Anthropic and your proxy can still drop traffic, and the TLS session won't prevent that.

What you can count on applies to one hop only, from Anthropic to your proxy. There, networks and systems in between can't read MCP payloads or change them. The session also means a routing fault can't deliver your request to a proxy that belongs to another customer. The hop from a member's app to Anthropic and the hop from your proxy to the MCP server are both outside its coverage.